# Walkthrough: giving an `ant` CLI profile its own `base_url`

Priya wants requests under her `staging` profile to go to a different API host without passing `--base-url` each time. She uses the latest version of `ant`, the Claude Platform CLI, where a profile is a named sign-in with stored settings.

Workspace and organization IDs are not the only things that `ant profile set` edits. It also writes `base_url`, `scope`, `client_id` and `console_url`, and the first of these is the one that she needs.

She begins by reading the profile, which changes nothing:

```bash
ant profile get --profile staging
```

Next she builds the edit from a pattern she already knows, `ant profile set workspace_id wrkspc_01... --profile other-ws`. In it, the key and the value are bare positional arguments, and `--profile` picks the target. (That workspace edit touches the config only; credentials already issued are unaffected until a new `ant auth login` under the profile.) With her host in the shell variable `API_HOST`, she swaps in her own key, value and profile:

```bash
ant profile set base_url "$API_HOST" --profile staging
ant profile get --profile staging
ant --profile staging models list
```

In the latest version of `ant`, unless a key or token is piped to the command, a request that passes `--profile` chooses its host in this order:

1. `--base-url`, if it is passed.
2. The profile's `base_url`.
3. `https://api.anthropic.com`, if the profile has no `base_url`.

`ANTHROPIC_BASE_URL` is ignored for such requests, so Priya's last command goes to the host that she stored.